**How to stop and redirect a running agent in Claude Managed Agents (Python)**

Claude Managed Agents (beta) is steered through events. To halt an agent partway through its work and give it a new direction, send a `user.interrupt` event and then a `user.message` event. A single request can carry the pair:

```python
client.beta.sessions.events.send(
    session.id,
    events=[
        {"type": "user.interrupt"},
        {
            "type": "user.message",
            "content": [
                {
                    "type": "text",
                    "text": "Instead, focus on fixing the bug in line 42.",
                },
            ],
        },
    ],
)
```

`send` returns once the events are queued, which is earlier than the moment the agent stops. What follows happens in three steps.

1. **The agent applies the interrupt.** Before it does, the session status remains `running`, and the interrupt's `processed_at` timestamp, which is set when an event finishes processing, is `None` in Python. Any model response being generated halts at once. Running tool calls can delay the interrupt.
2. **The turn closes.** The `user.interrupt` event shows up on the session's event stream, and a `session.status_idle` event ends the interrupted turn.
3. **A new turn begins.** The agent picks up the `user.message` that came after the interrupt.

The idle event in step 2 carries `stop_reason.type` set to `end_turn`. A turn that finishes naturally reports that same value, so the stop reason alone does not tell the two cases apart. A stream loop that breaks on the first `end_turn` would leave at the interrupted turn and miss the redirected one.

Open workflow runs change step 2: a run that is still running can hold the session in `running`, and the idle event might not arrive.